**Q: I assumed every Claude model can read any other Claude model's thinking blocks, since it's all one API. Wrong?**

Wrong, and it affects prompt caching. No model released earlier than Claude Fable 5.2 can read Claude Fable 5.2's thinking blocks, and no model released earlier than Claude Mythos 5.2 can read Claude Mythos 5.2's. Replay such a block to an older model and the Claude API drops it on that request, so the messages cache differs from that position onward. Two conditions keep the cache intact when you send thinking blocks back: the receiving model is able to read them, and you pass them back unchanged. Separately, caches are model-scoped, so moving a conversation to another model already forfeits the cache built on the first.